# How to Keep a Team Working When Claude Code Plan Limits Arrive

These steps are for administrators whose developers use Claude Code on a Claude Team or Enterprise subscription.

1. **Decide how interrupted tasks resume.** From Claude Code v2.1.234 onward, a task stopped by a session or weekly usage limit can wait for the reset and then continue automatically. Claude Code sometimes starts the wait unprompted, and otherwise the developer chooses it in `/rate-limit-options`. Set `autoContinueAtUsageLimit` in managed settings, the configuration you deploy centrally, to control across your fleet whether the wait starts on its own.

2. **Tell developers about `/usage-credits`.** Someone who has hit a session or weekly limit can run this command to request usage credits or manage them before the window resets.

3. **Explain when a model switch works.** After "You've hit your Opus limit" or "You've hit your Sonnet limit", choosing a model from another family with `/model` lets work continue. The session and weekly limits span all models, so the switch does nothing for those.

4. **Be ready to raise a spend limit.** Usage credits have ceilings that you set. A developer whose request would be billed to credits that have reached one sees a message naming it: "You've hit your individual spend limit", "org's monthly spend limit", or "team's shared budget". Open **Organization settings > Usage** at claude.ai/admin-settings/usage and increase the limit that the message names.

5. **Check for a reset time first.** When a spend limit message also names a plan reset time, waiting until then is an alternative to raising the limit.